**The tunnel stack's footprint on Kubernetes**

The Claude Enterprise MCP tunnel stack runs two pods on Kubernetes, each requesting 1 CPU and 1 GiB of memory. A rollout adds one more pod with the same request. The cluster prerequisite is therefore room for three such pods, even though only two run outside of a rollout.